Base input prices of $8, $4 and $2 per million tokens can all produce an identical $0.20 read price on the Claude API. The $8 models are Claude Fable 5.2 and the limited-availability Mythos 5.2, the $4 models are Claude Opus 5.6 and Opus 5.5, and the $2 model is Claude Sonnet 5. Each halving of the base price is offset by a doubling of prompt caching's cache-read multiplier, which is 0.025x, 0.05x and 0.1x respectively.